# How Claude Code matches sandbox domain entries

Claude Code's sandbox sends outbound traffic from sandboxed commands through a proxy that checks each host against domain lists. The setting `sandbox.network.allowedDomains` names the hosts that are approved in advance, so the sandbox doesn't prompt for them. It holds an array of strings, and each string is a domain, a wildcard pattern, or an IP literal, optionally followed by `:port`. The setting is unset by default, which leaves the permission mode to decide what happens to each new host.

Three rules govern matching.

**A plain name is exact.** An entry without a wildcard covers only the host it names. The entry `bitbucket.org` therefore doesn't match `ssh.bitbucket.org`, which is Bitbucket Cloud's SSH host. Covering a domain together with its subdomains takes two entries: `example.com` and `*.example.com`.

**The wildcard goes in front.** A pattern such as `*.example.com` matches subdomains. A `*` placed inside a name or at its end, as in `example.*`, matches nothing.

**The port suffix narrows an entry.** Adding `:port` restricts the entry to that one port, and omitting it matches every port. A portless `localhost` or IP entry consequently matches every service on that host.

All three rules appear in this settings.json:

```json
{
  "sandbox": {
    "network": {
      "allowedDomains": ["github.com", "*.npmjs.org", "api.example.com:443"]
    }
  }
}
```

The first entry pre-allows GitHub on every port, the second every npm subdomain, and the third a single API host on port 443 only.